**Delay after changing an MCP App entry point**

Up to about two hours can pass before Claude reflects an added or edited global entry point, the mark that lists an MCP App on the Artifacts page. Reloading the page doesn't get around the wait. A developer can skip it for their own account, though other users may still have to wait for the update. The shortcut is on the connectors page at claude.ai/customize/connectors/yours: after selecting the connector, its three-dot menu contains **Refresh tools list**.